Owen is building a newsroom assistant in which links show up from three places: reporters' messages, a custom archive lookup tool and web searches. He wants to decide which of those places can supply addresses that the assistant may open.

On the Claude API's beta Messages endpoint, the web fetch tool `web_fetch_20250910` has `url_sources` for this purpose. It controls which sources contribute to the set of URLs the tool may fetch, using three optional keys. `client_tool_results` covers results from client tools, `server_tool_results` covers results from server tools, and `user_input` covers URLs in user messages.

```json
{
  "type": "web_fetch_20250910",
  "name": "web_fetch",
  "url_sources": {
    "client_tool_results": {"type": "none"},
    "server_tool_results": {"type": "all"},
    "user_input": {"type": "all"}
  }
}
```

This definition excludes client tool results, such as those from Owen's archive tool. If he omits `url_sources` entirely, every source contributes.